A design systems lead keeps postponing one job: putting writing guidance next to every button, form and dialog in the shared component library, so that people stop switching to a separate style document. Brex had such a project on its backlog indefinitely until content designer Andy Reed took it on with Claude Code, Anthropic's agentic coding solution. He systematically added content-specific guidelines to every component of Brex's design system, pulling them from internal style guides, accessibility standards and external best practices. The work took a few days. "It would have taken me probably weeks if not months doing it manually," Reed said. According to Anthropic's October 2025 article, Brex engineers and designers then had content guidelines embedded directly in their tools, which removed the need for constant cross-referencing and reduced errors.